Missing output data and zero performance are kept apart in a plant's morning OEE figures, where OEE is shown as availability, performance and quality. A planned asset with no output data counts as unreported instead of being scored 0%; it is named, left out of the averages, and the exclusion is stated. Claude follows this rule under the `daily-production-report` skill in Anthropic's Claude for Manufacturing plugin.